**Q: So I'm building a little video app on the Zoom Video SDK for Web, and people come and go all the time. What should my code do when someone arrives or drops out?**

Arrivals and departures each have an event in the Zoom Video SDK for Web. `user-added` means a new participant joined: your handler fetches the participant list with `client.getAllUser()` and renders video for users whose `bVideoOn === true`, meaning their video is enabled. `user-removed` means a participant left: take `userId` from the payload and clean up their video element with `stream.detachVideo(userId)`, where `stream` is the media stream from `client.getMediaStream()`.

```javascript
client.on('user-added', (payload) => {
  const users = client.getAllUser();
  // Render videos for users with bVideoOn === true
});

client.on('user-removed', (payload) => {
  const { userId } = payload;
  stream.detachVideo(userId);
});
```